**Q: I like leaving Model Improvement on in Claude, but I'd like one conversation kept out of it. Do I have to flip the setting off first?**

You can use an incognito chat and leave the setting alone. On Claude Free, Pro and Max, incognito chats are not used to improve Claude, even when Model Improvement is enabled in your privacy settings. Model Improvement is the option that allows Anthropic to use your chats or coding sessions to help make Claude better. There is one caveat from Anthropic: conversations flagged by its safety classifiers may still be used to improve internal trust and safety models, detect harmful content, enforce its policies, or advance its safety research.